The user-management endpoints of the Admin API are currently in beta for Claude Enterprise organizations. With them, admins can programmatically create groups, add members, remove members, and read the organization's custom roles. The Admin API also works with project tags, a beta feature for seeing spend by a label such as a WBS code or client-matter number: it can list the tags, add values to a tag's list, and set the tags on a project.